**My paths look like `safeguards-data/slab/`, not `slab/`. Do different deletion rules apply?**

*Everything I've heard about EFS buckets mentions top-level prefixes.*

The rules are the same. If your customer-owned Amazon S3 bucket for Enterprise Frontier Safeguards (EFS, beta) uses `safeguards-data/`, both what deletes data and what protects object versions carry over to the matching prefixes beneath it.

For example, objects under `safeguards-data/slab-manifest/` build up because Anthropic's software never deletes them. Under `safeguards-data/media/`, the media-erasure role can permanently delete object versions. Under `safeguards-data/slab/`, only the lifecycle rules can permanently delete a version, as long as versioning is on and the bucket policy keeps its `NobodyHardDeletesSlabVersions` statement.